The Claude desktop app is the app for using Claude on a computer, and it is a different product from the Claude Science desktop app despite the similar name. The Claude Science desktop app was a separate program and has closed. Claude Science opened in a chat inside the Claude desktop app is the current Claude Science.